A tool added at turn five, or a formatting rule set in a mid-conversation system message, lasts only while the message declaring it is part of what gets sent. If that message falls in the range replaced by a summary, its effect ends when the summary is adopted, and it must be declared again. This applies to Claude API on-demand compaction (beta `compact-2026-09-04`), for text in `role: "system"` messages and for `tool_addition` / `tool_removal` blocks. Check the `compaction` block for `tool_changes`: when present, the tool changes persist and only the text instructions need restating.